The pilot of a pet-grooming booking assistant ended last month, and its Claude key is still active under the name "temp". The developer wants a cleanup script that switches the key off and labels it so that nobody wonders about it later.

One call to the Claude Platform Admin API does both jobs. In the Python SDK, `client.organization.api_keys.update` takes the key's ID, which begins with `apikey_`. Passing `status="inactive"` deactivates the key, and passing `name` renames it.

```python
import anthropic

client = anthropic.Anthropic()

api_key = client.organization.api_keys.update(
    "apikey_01Rj2N8SVvo6BePZj99NhmiT",
    status="inactive",
    name="Retired grooming pilot",
)

print(api_key.id, api_key.name, api_key.status)
```

The returned object shows the key's `id`, `name` and `status`, so the script can log the outcome. To find the ID first, she can loop over `client.organization.api_keys.list`, whose results include `id` and `name`.